A product owner with a long bug backlog has heard that software can now draft repairs by itself. His doubt is practical: how often would a team accept such a repair into its own product?

One answer comes from Doctolib, the European healthcare platform. According to Anthropic's case study, Doctolib's remote agents, built on Claude Code and powered by Claude Opus 5.5, proposed a fix for every bug identified. Half of those fixes were accepted and merged. The decision rested with people, since each fix was accepted and merged by the team that owns the affected product. The case study also gives the agents' overall share of delivery at the time: they accounted for 10% of all pull requests, the proposed code changes submitted for review, at Doctolib.